`/bill` is the cost command of Abo Fles, a plugin in the Claude marketplace. According to the listing, it shows what the current session's subagents cost, as the unit index per model and side and as real tokens and dollars. Sides are the roles the plugin gives its agents, such as Analyse, Verify and Approve. It also shows what Abo Fles saved versus running them all on one model.

```
/bill
```